**Q: I already have timings for the winning setups from earlier in my Claude latency search. Can those go in the report?**

The reported numbers come from a new measurement. The last stage of a measured latency search for a Claude API workload re-runs both chosen results in a fresh pass. Those two results are the best at no more than today's cost and the best within the cost limit per task. A pass runs the setups over the same tasks, interleaved, with the baseline (the current setup) among them.

The figures from that fresh pass are the ones reported, and the user then decides. The re-run is part of the plan from the start: the plan is priced with it held back.